Anthropic Sandbox Runtime (`srt`) takes its restrictions from `~/.srt-settings.json`. The file has a `filesystem` object, with keys such as `denyRead`, `allowWrite` and `denyWrite`, and a `network` object with `allowedDomains` and `deniedDomains`. The README gives this example:

```json
{
  "filesystem": {
    "denyRead": [],
    "allowWrite": ["."],
    "denyWrite": ["~/sensitive-folder"]
  },
  "network": {
    "allowedDomains": [],
    "deniedDomains": []
  }
}
```

With these settings, a sandboxed Model Context Protocol (MCP) server that tries to write into `~/sensitive-folder` fails with "EPERM: operation not permitted".